**The same connector share shows up twice**

Kwame's internal report counts how often members let artifact viewers use their connectors in Claude. The total looks inflated, because one designer's connector appears several times on the same artifact.

His report reads `claude_artifact_connector_share_created` activities from the Compliance API (`GET /v1/compliance/activities`) and ignores their `action` field. `created` means a new share. `replaced` means the share took the place of that member's earlier share of the same connector (MCP server) on the same artifact, with a new set of approved calls. `unspecified` is listed but never emitted. Values may be added over time, and an unrecognized value should be treated as `created`. In Python:

```python
if activity["action"] == "replaced":
    replacements += 1
else:
    new_shares += 1  # "created" and unrecognized values
```